**`tool_addition` and `tool_removal` blocks**

`tool_addition` and `tool_removal` are the content blocks that express mid-conversation tool changes, a Claude API beta (header `inline-tools-2026-09-15` or `mid-conversation-tool-changes-2026-07-01`) available on models such as Claude Opus 5.6 but not Claude Sonnet 5. Each block goes in the `content` of a `{"role": "system", ...}` message appended to `messages[]`. In Python:

```python
{"role": "system", "content": [
    {"type": "tool_removal", "tool": {"type": "tool_reference", "name": "get_weather"}},
]}
```